`status: "running"` on a call's first `tool_result` is what lets that call take more than one result in the Claude Messages API. Without a `status` field, the first result is final, whatever its `content` says, and the call is never async. A second result then triggers the 400 error ``unexpected `tool_use_id` found in `tool_result` blocks`` and must be dropped. For a custom tool that will report again, answer first like this:

```json
{
  "type": "tool_result",
  "tool_use_id": "<id of the tool_use block>",
  "status": "running",
  "content": "Indexing has started."
}
```